While tidying the configuration, a junior sysadmin deleted a model that the marketing team's daily scheduled tasks relied on. The tasks kept running on a substitute. He now expects to ask each marketer to reopen every task and reselect the original.

That cleanup isn't needed. In Claude Desktop on third-party (3P) 20.10192.0 or later, a scheduled task whose model disappears from the administrator's list continues on another listed model: usually one of the same family with the same or a newer version, or else the default model. The move is reversible. Once the administrator lists the original model again, the scheduled task goes back to it.

The sysadmin restores the deleted entry in `inferenceModels`, the key that defines the models in the picker, using the exact model ID that the provider expects.